**Q: What differs between `VertexBackend.fromEnv()` and `GoogleCloudBackend.fromEnv()`? Same credentials, same variables?**

The credentials mechanism is shared, and the variables are not. In the Anthropic Java SDK, `fromEnv()` relies on Application Default Credentials for both Google Cloud backends, but each reads its own pair of environment variables.

`VertexBackend.fromEnv()`, for Claude Models on Google Cloud (Google managed), reads `CLOUD_ML_REGION` and `ANTHROPIC_VERTEX_PROJECT_ID`.

`GoogleCloudBackend.fromEnv()`, for Claude Models on Google Cloud (Anthropic managed), reads `ANTHROPIC_GOOGLE_CLOUD_WORKSPACE_ID` and `ANTHROPIC_GOOGLE_CLOUD_PROJECT`. This backend is in beta.

`fromEnv()` isn't the only way to create them. Each class also has a `builder()` method, so `VertexBackend.builder()` and `GoogleCloudBackend.builder()` are both available.